**Q: I run a team and got pointed at the Claude Academy course "Deploying Claude Enterprise with Confidence." Is it meant for me or for IT?**

It's written for the admin who is leading or assisting with the company's Claude Enterprise rollout, and specifically for the Owner. The reason is access: the five rollout decisions it covers (Structure & Identity, Access, Governance, Spend, and Visibility) are organization-wide settings, and they take Owner-level access. Every "you" in the lessons assumes the reader sits in that seat. If you lead a team but aren't the Owner, expect the lessons to address someone who can act on those organization-wide settings.